The Definely plugin in the Claude marketplace lists 20 tools. Grouped by what their names refer to, five deal with document structure and text retrieval, three with defined and undefined terms, two with cross-references, five with vault search, three with proofing and issues, and two with uploading and preparing a document. Examples include `get_document_table_of_contents`, `find_precedent_in_vault` and `definely_upload_document`.